`unexpected tool_use_id` is the error the Claude API returns when a `tool_result` block arrives that it cannot pair with a tool call. With threshold compaction (beta, `compact_20260112` edit) and async tools, it appears if you removed the messages preceding a `compaction` summary block while a call was running there, then sent that call's later results. The prevention has two parts: pass the block back as usual, and leave every original message in front of it. Those messages stay even once the call has ended.